The `--dangerously-skip-permissions` flag lets Claude Code operate unattended inside a development container (dev container). This works because the container runs Claude Code as a non-root user and keeps command execution confined to the container. The isolation has limits: Claude remains able to change any file in the bind-mounted workspace, and those changes appear directly on the host. It can also reach whatever the container's network policy permits. A malicious project could exfiltrate anything accessible in the container, including credentials in `~/.claude`, so the flag belongs only with trusted repositories.

```bash
claude --dangerously-skip-permissions
```